Model inference inside a Claude Managed Agents (beta) session draws from the organization's standard ITPM and OTPM limits, meaning input and output tokens per minute. Running in a session gives no exemption from them. The Managed Agents endpoints have their own per-organization requests-per-minute (RPM) limits, which are separate from the Messages API token limits, but those RPM limits apply to requests to the endpoints and don't replace the token limits for inference.